Grace, a full-stack developer, asks her chat agent to compare three chip makers. It requests the analysts and then nothing more happens. She suspects a hang.

The session is waiting on her code. In Act 5 of the research-desk workshop for Claude Managed Agents (Anthropic's cwc-workshops repository), the head-of-research agent calls a custom tool, `dispatch_analysts`, whose work is done by the app's server. Until the server sends a result, the head's session sits idle at `requires_action`.

TODO(workshop-7) in `src/lib/orchestrator.ts` closes the loop. When the head's stream delivers `agent.custom_tool_use` for `dispatch_analysts`, the handler runs the analysts and sends the compiled scorecards back as a `user.custom_tool_result`, matched by the tool-use event's id. Grace then restarts `npm run dev`, since the orchestrator is a long-lived in-process watcher.